**Where should the cutoff go on a ranked list of Claude API cost levers? Mine has a long tail of small ones.**

Two tests end the list. Drop a lever from validation if its savings ceiling, the most it could save, is a small fraction of the bill. Drop it as well if the saving would not repay the runs and effort needed to validate it.

An eval cycle is a pass that checks cost and quality after a change, and every run that exercises the model spends real API money. A minor lever can cost more to verify than it returns.

Expect to cut a lot, since most levers do not earn a place on any given workload. State in your report where the list stops.